To examine, say, how one team used chat and Claude Cowork over the past two weeks, a Claude Enterprise admin picks that team, sets the time range, selects those products, chooses focus areas, and optionally adds custom questions that Claude answers during its transcript analysis. Together these choices form the scope of a smart report. The range can reach back no further than the last 28 days. Claude Code and the unified chat and Cowork experience are the other product options, though Claude Code is excluded where it runs under zero data retention.